**`@Claude what can you access from this channel?` as a GitLab check**

`@Claude what can you access from this channel?` is the message that confirms the Claude Tag GitLab connector from the channel side. Sent in a new thread in any channel where the connector is on, it returns GitLab among the things Claude can access. The other sign of a successful setup is on the admin side, where GitLab appears on the **Claude's connectors** tab.